Sales reps at a warehouse-robotics software firm keep asking engineering, "Which Claude models can we quote if the buyer wants to choose who holds the safety data?" The answer depends on where the product runs.

Enterprise Frontier Safeguards (EFS) puts an eligible customer's safety data in a bucket held by the firm or by that customer. For customer traffic it is in beta on the Messages API, and offering it takes Anthropic's approval. Three lines cover the model question:

- **Claude Platform on AWS:** "All models".
- **Claude API and Claude Models on Google Cloud (Anthropic managed):** 16 named models across the Fable, Opus, Sonnet and Haiku families.
- **Amazon Bedrock (bedrock-runtime) and Claude Models on Google Cloud (Google managed):** only Claude Fable 5.2, Claude Fable 5.1 and Claude Fable 5.

A rep first finds the deployment's platform, then quotes from the matching line.